**Setup needs a token and has no valid one**

Adding its certificate authority (CA) to a Claude Enterprise MCP tunnel is one job for which setup needs a token. With none in hand, or with one that setup failed with, ask an Owner or Primary Owner for a fresh setup token from the tunnel's **Setup tokens** area. Store it if you deploy with Helm, run setup, and have it revoked after success. Should the identical failure return, contact your Anthropic account team. That sequence is the repair called "Run setup with a new token", and on a research preview tunnel it holds from release 3.0.0 onward.